Revvity Signals AI has a single entry under the Tools heading of its Claude marketplace listing: the Revvity Signals AI Connector. No other tool appears there. The listing as a whole covers natural language access to the Signals electronic notebook and connects Claude.AI assistants to the Revvity Signals scientific intelligence platform.